A loop that reads a Claude API stream in C# sometimes has to recognize the event that stops the message. Each item in that loop is a `RawMessageStreamEvent`, and its TryPick methods identify the event kind. The C# SDK names them by removing the `Message`/`Raw` prefix, which leaves only the word "Stop" for this case. The correct call is therefore `TryPickStop`; a longer `TryPickMessageStop` is not part of the type.